**Using a different JSON Schema version in MCP**

A Model Context Protocol (MCP) schema that needs a JSON Schema version other than the 2020-12 default can name that version explicitly. The declaration is a URI placed alongside the schema's other keywords:

```json
{
  "$schema": "https://json-schema.org/draft/2020-12/schema",
  "type": "object",
  "properties": {
    "name": { "type": "string" }
  }
}
```

This sample happens to spell out 2020-12, and a different dialect's URI goes in the same place. The key that carries it is `$schema`, which embedded schemas are permitted (MAY) to include under SEP-1613, created on 2025-10-06. Current requirements live in the MCP specification.